An engineering manager reads a favorable one-word verdict on his team's disclosure and is about to tell everyone that a patent is coming. He should check what the word means first.

In the invention-intake skill of Anthropic's claude-for-legal ip-legal plugin, PURSUE means that enough of the six screens are clear, or clearly fixable, to warrant a prior-art search and attorney review. It stands for "passes the initial screen, investigation warranted" and does not mean "patentable." Had the memo said INVESTIGATE, one or more screens would have flagged something needing more information, specialist review, or a clarifying question back to the inventor before a pursue-or-decline decision can be made. With that verdict Claude must name the specific open item, so the manager would know what has to be answered. The accurate message to his team is that a search and an attorney's review are warranted.